The co-founder of a two-person recipe app watches the monthly API bill closely. His partner plans to adopt Claude Sonnet 5.6, and he has heard that this model's reasoning step can't be switched off. He wants to know whether that reasoning costs money and how to keep it in check.

It does cost money. Thinking, the reasoning Claude does before it answers, is billed as output tokens, according to Anthropic's changelog entry dated December 21, 2026. Because thinking is always on in Claude Sonnet 5.6 (`claude-sonnet-5-6`), disabling it to save tokens isn't an option. Anthropic's advice for developers who want to use fewer tokens is to choose a lower effort level with the `output_config.effort` parameter. Setting `thinking.type` to `between_tools` to skip up-front thinking is no alternative, since that value returns a 400 error on Sonnet 5.6.